"We always plan to write the tests afterward, and we never do," a backend engineer at a shipping firm admits. Her projects begin with a careful design, turn into rough code, get cleaned up, and end with nothing to check them.

Anthropic's Security Engineering team had the same pattern. The July 24, 2025 article "How Anthropic teams use Claude Code" quotes their old workflow as "design doc → janky code → refactor → give up on tests".

With Claude Code, Anthropic's agentic coding tool, the team moved to three practices. They asked Claude for pseudocode, an informal outline of the program's logic. They guided it through test-driven development, in which tests are written ahead of the code they check. And they checked in periodically as the work progressed. Anthropic said the result was more reliable, testable code.